A real estate portal wraps every Claude call in a helper that retries on failure without limit. Now it is adding long neighborhood reports that use server tools and continue across several calls, and the finance lead asks what one report can cost.

With Resumable Messages, a beta of the Claude API (header `resumption-2026-10-08`) where a paused turn continues through a resumption token, the API bills each request that it serves, and retries are included. Each resuming request also counts the earlier output as input. The portal should set a budget for the turn and stop at its own limit, because a turn can pause many times. The retry helper needs care for another reason: retrying a failed resuming request can run server tools again. With automatic resuming in the Python SDK, `BetaAutoResumeMiddleware(max_resumes=3)` limits the resuming requests of each turn, and those requests are billed as well.